**`anthropic-beta` on a fallback credit retry**

The `anthropic-beta` header of a fallback credit retry has to carry the same betas as the refused Claude request. Fallback credit (beta `fallback-credit-2026-07-01`) redeems a refusal's token only when the retry matches that request, and a beta sent on just one of the two can fail the match. The resulting message is the same one that a body difference produces, so it doesn't point at the header. Removed thinking blocks are the other thing to check when the bodies appear equal.